Organization Settings shows the Claude Security launch offer's promotional balance in two places. Organization admins can open Organization Settings > Usage and look under **Services**, or open Organization Settings > Claude Security and look under **Spend limit**. The offer gives Claude Enterprise organizations promotional credits, through December 31, 2026, for Claude Security, the codebase vulnerability scanner in beta.